# How to run a first session in Claude Code

**1. Get set up.** If you have Claude Desktop, you have nothing to install: sign in and open the "Code" tab. The alternative is a terminal install, which takes roughly two minutes. Then run this command once, which is sufficient to begin working:

```
/init
```

**2. Choose the task.** Pick something real but contained. The ideal candidate is a bug or chore that you have been postponing because it is tedious rather than difficult.

**3. Switch to plan mode.** Press Shift+Tab to cycle through the modes until you see "plan". In this mode Claude proposes exactly what it intends to change and lays out which files it will touch. Nothing is modified until you approve, so you can read the proposal before any edit reaches your code.

**4. Point Claude at the code.** An @-mention names a path in your prompt, and it works on a directory as well as on a single file. To ask about a whole directory:

```
Look at @src/components/ and tell me which components are missing tests.
```

To ask about one file:

```
The test in @tests/scheduler.test.ts is flaky — figure out why.
```

**5. Arrange to be told when long work ends.** Claude Code lets you configure a Stop hook that sends a desktop notification when a long task completes. With that hook in place, you can start a refactor, step away from the keyboard and be notified when it finishes.